Memory tools are how a Claude Managed Agents agent on Amazon Bedrock reaches a memory store, the beta feature that preserves agent memory between sessions. The service runs these tools. The agent does not get to the store through a directory mounted in its sandbox on Amazon Bedrock. Setup instructions for this arrangement come from AWS's documentation, and memory store requests there use the `managed-agents-2026-04-01` beta header.